Resuming an interrupted certificate authority (CA) replacement on a Claude Enterprise MCP tunnel depends on a value written down at the start. Take the case where setup halted at the two-certificate limit: restarting from the top is ruled out, so you free a place and pick up at **Run setup**, carrying that saved value forward. The value is the old CA's fingerprint. For a setup-created CA, it is captured in step one, **Record the old fingerprint**.